A data analyst distrusts graphs in incident reports when he cannot tell where the numbers came from, and he asks what an agent-written report would plot. In Anthropic's "Ship Your First Managed Agent" workshop sample, the `postmortem-report` skill requires the agent's postmortem PDF to carry at least one chart drawn from real data. The agent is told to compute it in its own script from this log file:

```
/mnt/session/uploads/app.log
```

The skill offers p99 latency (the 99th-percentile response time) or error rate per minute for each paged service as examples, and these are suggestions rather than the only permitted measures. It also requires the deploys to be marked on the chart, so the analyst can compare release times with changes in the line. The workshop's dashboard itself runs on mock data for a fictional e-commerce stack.